The validation and compatibility rules in a Claude Fable 5 coding prompt limit defensive code to where it is needed. They form the second half of a prompt against unrequested tidying or refactoring at higher effort settings:

```text
Don't add error handling, fallbacks, or validation for scenarios that cannot happen. Trust internal code and framework guarantees. Only validate at system boundaries (user input, external APIs). Don't use feature flags or backwards-compatibility shims when you can just change the code.
```